A front-end developer writes code with an AI assistant in her terminal, then switches to the browser, finds the page broken and copies error messages back by hand. She would like the assistant to look at the running page itself.

Anthropic announced a feature for this on December 18, 2025: an integration between Claude in Chrome, its browser extension, and Claude Code. Anthropic called it the extension's most requested feature. It described the workflow in three steps: build in the terminal, verify in the browser, and debug with Claude reading console errors and DOM state directly. DOM stands for Document Object Model, the structure of a webpage. Because Claude reads the errors and page state directly, she doesn't need to relay them. The integration was announced in the same update that expanded Claude in Chrome to all paid plans.